A platform engineer lets a Claude Managed Agents (beta) agent run maintenance scripts on a self-hosted worker, while database migrations wait for a human's approval. For convenience, he exported `ANTHROPIC_API_KEY` in the shell where those scripts execute.

That convenience undermines the approval step. A paused call is approved by sending a `user.tool_confirmation` event to the session, and Anthropic's reference custom tool loop for Python accepts the first processed one, whoever sent it. A script able to use the right credentials can thus approve its own call. Three kinds of credential make this possible: an API key, a Claude API access token, and a self-hosted worker's cloud credentials.

All three should be kept out of the script's reach, starting with that exported key. Where this can't be done, the client records its user's answer before sending it and runs an `ask` call only when that record allows it.